Reviewers of a museum audio-guide app notice that the "why this exhibit?" panel is always blank. The panel is meant to show the reasoning behind each recommendation, and the app makes Claude call an exhibit-lookup tool on every request to the Claude API.

Forcing the call explains the blank panel. The app uses adaptive thinking, where Claude thinks when the request calls for it, together with a `tool_choice` of `tool`. That combination works, as does `any`, but the response starts directly with the tool call and contains no thinking block. Code that reads such a response should expect `tool_use` first.

One exception matters when the app changes models: those that don't support forced tool use reject it on every request. If the team wants Claude to be able to think before the lookup, `auto` with a prompt that says when to call the tool allows it.